**`host_constraint` showed up in a Claude Tag credential event. We never set a field by that name.**

You set it as `allowed_hosts`. The Activity Feed's `ccr_agent_proxy_credential_updated` event reports what changed on a Bundle credential in `updated_fields`, and it renames that one field to `host_constraint`. The other two keep their names: `display_name` and `auth`.

`path_prefixes` has no entry in that list. Changing only the path prefixes records `ccr_agent_proxy_rule_updated` and no credential event, whereas changing hosts records both a credential event and a rule event. If your organization uses a customer-managed encryption key or couldn't be checked for one, `updated_fields` is empty. The Claude Tag API is in beta, for Claude Enterprise organizations only.